**Help-desk reference: symptoms and fixes for Claude's iOS app integration**

The Claude iOS app can act through system apps such as Calendar and Reminders on all Claude plans, and it can read Apple Health data in a beta for certain plans. Match the user's complaint to a row.

| Symptom | What to have the user do |
|---|---|
| Claude never offers to use their apps | Install the latest Claude iOS app from the App Store, phrase the request more specifically, then restart the app and retry. |
| No permission prompt appears | Confirm the app that needs permission is installed and set up, review Settings > Privacy & Security, and ensure Claude for iOS has the necessary permissions enabled. |
| Calendar events don't open correctly | Verify that a calendar app is installed, that the preferred one is the default for calendar events, and that it is up to date. |
| Health data is missing or incomplete | Confirm a Pro, Max or Ultra plan and a US location, then check the shared types in Settings > Health > Data Access & Devices > Claude. |

The health row often needs follow-up. Having the user ask about one specific data type, such as steps, shows which categories Claude can reach. The data may also not be recorded, because some types require an Apple Watch or compatible device. When a metric was added only recently, there may not be enough history for Claude to analyze a trend.